A stack trace about invalid response data may point to the line that reads a property and not to the `client.messages().create(params)` call that fetched it. That is the default behavior of the Anthropic Java SDK. A Claude API response with a wrongly typed value is returned without an error, and properties that are never accessed directly never trigger one. Direct access to the mismatched property is what throws `AnthropicInvalidDataException`.